**What `deniedModels` and an `"exact"` list do to a blocked model in Claude Code**

When `deniedModels` names a model, or an `availableModels` list with `availableModelsMatch` set to `"exact"` omits it, Claude Code (v2.1.283 or later) treats it as a blocked selection. The model is hidden from the `/model` picker, and `/model <name>` rejects it. At startup, if `--model`, `ANTHROPIC_MODEL` or the `model` setting names a blocked model ID, Claude Code uses the Default option instead. A hook or background request naming a model that `deniedModels` blocks, such as an agent hook's `model` field, runs on the session's model.